**`claude_survey_closed`**

`claude_survey_closed` is an activity type in the Claude compliance activity feed, `GET /v1/compliance/activities`. It records that an organization admin closed an in-app survey before its end date, which ends the collection of responses. The `survey_id` field identifies the closed survey with a tagged ID such as "srvy_01HX...". A survey that simply reaches its end date records no event.